**A cloud session type that server-managed policy doesn't reach**

Policy that an administrator delivers as Claude Code server-managed settings misses one kind of cloud session: those started by Claude Tag. An organization with a self-hosted environment can still get policy to these sessions by placing the managed settings file in its runner image, since they read that file. For control over the product's own configuration, administrators go to the Claude Tag admin settings.